# How to Write the Closing Message in k12-lesson-plan-creation

Anthropic's `k12-lesson-plan-creation` skill, part of Claude for Teachers, builds a lesson package for a K-12 teacher. Every turn that outputs documents ends with exactly one closing message, and that message does three things in a set order. These are the skill's instructions to Claude.

**1. Lead with a print offer, if one applies.** Look at the lesson's Materials list. If it names equipment that the classroom has and that a paper version can stand in for (coins, blocks, dice, a hundred chart), open with a bolded offer to print it:

> **This lesson uses base-ten blocks — want me to make a printable set in case yours are short?**

Items whose content the lesson wrote are a different case. Word cards, a source excerpt or a sorting mat with this lesson's categories already ship with the package.

**2. Ask about satisfaction.** Ask whether the teacher is satisfied with every artifact produced, meaning each document made, or wants changes. The skill says not to skip this ask. Its sample wording is: "Take a look at the lesson plan, student materials, and observation template — anything you'd like me to adjust?"

**3. Offer 3–4 iteration options.** They should be high-leverage, specific, and customized to the subject and topic. Avoid "let me know if you want changes," which the skill calls a non-offer. For a 3–5 ELA reading comprehension lesson, the skill gives this model: "Would you like to (1) add more scaffolds for English learners, (2) differentiate by proficiency level, or (3) adapt to be specific to your state standards?"